**`always_ask` and `auto` as causes of a paused Managed Agents tool call**

`always_ask` and `auto` are permission policies in Claude Managed Agents (beta `managed-agents-2026-04-01`) that can lead to `"evaluated_permission": "ask"`, the marker of a tool call waiting for the client's answer. A call governed by `always_ask` gets this value. A call governed by `auto` gets it when no determination was reached. The following tool entry from an agent definition sets `auto`, so its calls can pause for approval:

```json
{
  "type": "agent_toolset_20260401",
  "default_config": { "permission_policy": { "type": "auto" } },
  "configs": [
    { "name": "web_fetch", "enabled": false },
    { "name": "web_search", "enabled": false }
  ]
}
```